**Getting a validation message in front of the model in MCP**

For a model to fix its own tool arguments, it has to see the message explaining why they were rejected. Model Context Protocol (MCP) proposal SEP-1303 ties that visibility to one reporting mechanism, the tool result flagged `"isError": true`, which MCP calls a Tool Execution Error. According to the proposal, a validation failure delivered this way reaches the model, which can understand it and self-correct without human intervention. SEP-1303, created 2025-08-05, is Final and kept as a historical record, so it does not reflect changes made to the protocol afterward.